The Terraform module for a platform's buckets arrives only after approval, so it is useful to trace the sequence backward. Along the way, the Anthropic account team asks the company to accept the Enterprise Frontier Safeguards (EFS) terms for customer use. Before that comes the company's request for approval. Earlier still, it links all the Google Cloud projects involved, including any separate one holding the buckets or encryption key. This one-time sequence is how a company gets access as an EFS platform, in beta on Claude models on Google Cloud (Google managed).